A university research group is restarting a project that was shelved last year. Its systems administrator, Priyanka, finds the archived arrangement that once let their compute jobs obtain Claude API tokens without a stored key. She tries to edit it for the new term and gets HTTP 400 back.

What she found is an archived federation rule. A federation rule binds an external OIDC identity to Anthropic and mints OAuth access tokens for it. The Claude API's beta Update Federation Rule endpoint, `POST /v1/organizations/federation_rules/{federation_rule_id}`, cannot change a rule once it has been archived, and it answers such a request with 400. Adjusting the request body will not help, even with a valid `org:admin` OAuth token, because the rule's archived state is what blocks the call. Priyanka leaves the archived rule alone and creates a new federation rule with the settings that the project now needs.